Tomás leads a three-person growth team and is writing a short handout on a new Claude add-on. He wants his colleagues to see at a glance which kinds of work it comes prepared for, with the exact names so that nobody is confused later.

The Windsor.ai for Web Analytics plugin includes seven skills, each covering one area of work. Three are tied to a single Google product: google-analytics-4, google-business-profile and google-search-console. Two cover groups of other tools, with product-analytics for web and product analytics platforms and seo-tools for SEO and webmaster data. The last two cut across data sources: web-analytics-get-started deals with setup, and web-analytics-insights deals with reporting and comparison. Tomás copies the seven names from the plugin's Claude marketplace listing into his handout, grouped in that way.